**Runbook: give a nightly job its own Claude deployment in Microsoft Foundry (Python)**

*Goal.* A chat feature already calls a deployment named `claude-opus-5-6`. A nightly report job uses the same model, Claude Opus 5.6, and the team wants to manage its rate limits separately.

*Why another deployment fits.* In Microsoft Foundry, a resource holds security and billing configuration, and the deployments inside it are the model instances that the API calls. One resource can contain several Claude deployments, and one model can be deployed more than once under different names to manage separate configurations or rate limits.

*Steps.*

1. In the existing resource, deploy `claude-opus-5-6` again under the name `nightly-reports`. Choose the name carefully, because it cannot be changed afterward. Claude Opus 5.6 is hosted on Anthropic only and has a data retention requirement to check before deployment.
2. In the job's environment, define `ANTHROPIC_FOUNDRY_API_KEY` with your API key. The SDK's Foundry client also needs either a resource name or a base URL. It reads those automatically from `ANTHROPIC_FOUNDRY_RESOURCE` or `ANTHROPIC_FOUNDRY_BASE_URL` when defined; the base URL variable applies to every SDK except C#. The code below passes the resource name directly.
3. Call the new deployment, with its name in `model`:

```python
import os
from anthropic import AnthropicFoundry

client = AnthropicFoundry(
    api_key=os.environ.get("ANTHROPIC_FOUNDRY_API_KEY"),
    resource="example-resource",  # your resource name
)

message = client.messages.create(
    model="nightly-reports",  # deployment name
    max_tokens=1024,
    messages=[{"role": "user", "content": "Hello!"}],
)
print(message.content)
```

The chat feature keeps sending `model="claude-opus-5-6"`, the name of the original deployment.